**Same files, new content scan. What are my options, and what if I have none?**

There are two, and neither is a rescan call, since the Plugins API has no such request and reading a version never starts a scan.

1. **Upload the files as a new version.** This works for an organization-owned plugin in a `manual` marketplace, and the new version gets its own scan.
2. **Retry in claude.ai, if a retry is offered.** It scans the waiting version or, when there is none, the served version. Any other version, such as a release pipeline's new build, is out of its reach.

When neither route is open to you, contact support.